A graduate student clones her lab's repository into a new folder, opens Claude Code there, and finds that the bar she configured at the bottom of the interface is empty. The same setup works in her other projects:

```json
{
  "statusLine": {
    "type": "command",
    "command": "~/.claude/statusline.sh"
  }
}
```

The likely cause is workspace trust. The status line, the bar that displays a script's output, stays blank until the workspace trust dialog has been accepted. The `statusLine` setting executes a shell command, so Claude Code applies the same workspace trust rule to it that it applies to hooks in settings files.

She has two ways to satisfy the rule. She can accept the dialog for the new folder itself, or accept it for a parent directory whose trust extends to that folder. Either is enough. To enable the status line, she restarts Claude Code and accepts the trust dialog.